An engineering manager at a fitness company is writing an onboarding note for a contractor who will build video classes into an iPhone app. He wants to give the contractor just the official links, one for setup guidance and one for looking up classes.

The Zoom plugin's Video SDK iOS Reference Map gives two such links. The plugin is a partner-built Claude plugin for planning, building and debugging Zoom integrations, kept in the GitHub repository anthropics/knowledge-work-plugins. Its map lists two docs anchors for the Zoom Video SDK on iOS:

- Integration docs: https://developers.zoom.us/docs/video-sdk/ios/
- API class index: https://marketplacefront.zoom.us/sdk/custom/ios/annotated.html

The two live on different hosts, developers.zoom.us for the integration docs and marketplacefront.zoom.us for the class index, so the manager should copy both addresses into the note. The map itself is at `partner-built/zoom-plugin/skills/video-sdk/ios/references/ios-reference-map.md`.